At the end of each month, the accountant at a small chain of gyms matches Paytm payments against the books. He moves between dashboard screens to find a transaction, check a refund and see whether money has settled, and he doesn't know how to write code against an API.

Paytm Payment Gateway, listed on the Claude marketplace, addresses this routine. According to its listing, a user who connects a Paytm merchant account to Claude can look up transactions, search payment links, track refunds, review settlement status and reconcile payments, "all through conversation." The listing adds: "No dashboard switching, no API calls."

For the accountant, those five tasks cover the month-end work. Once the gym chain's merchant account is connected, he can put his questions about transactions, refunds and settlements to Claude in plain language, as the listing describes.